A session's `/workspace` volume in self-hosted Claude Managed Agents on Docker Compose is removed by the stack, along with every file in it, on a schedule set by the session's state:

| Session state | When the volume goes |
| --- | --- |
| Archived | Within about 1 hour |
| Deleted | Within about 2 hours |
| Idle with no tool call waiting | 7 days after its last turn |
| Ended by a failure, even if you archive it | 7 days after its last turn |